**Suppose our 5-minute Security posture job is offline overnight, about nine hours. The 4-hour window won't reach back that far when it restarts. Are those activities lost?**

They aren't, provided you also run the daily re-read. Once a day, run the same loop against the Compliance API Activity Feed with a look-back window of 15 days in place of 4 hours. When frequent runs fail or stop for longer than 4 hours, the next daily re-read picks up the activities they missed. It does a second job as well: a Security posture activity can become queryable well after it was created, and the 15-day window catches one that appears up to 14 days after its `created_at`. Skip any `id` already stored.